For the `foreach ($runner as $message)` loop to end once a reply contains no tool call, PHP code that supplies its own tool results to the Claude SDK's beta tool runner must do nothing on that turn. Leaving the runner's state alone is what allows the exit. In practice, the code collects its `tool_result` entries into an array such as `$toolResults` and tests `$toolResults !== []` first. Only a non-empty array leads to a call to `$runner->pushMessages()`.